**Q: What's the command to switch permission modes in Claude Code? And how do I tell which one I'm in?**

There's no separate command to memorize for each of the everyday modes. Press shift-tab, and Claude Code steps to the next one in a cycle of four: manual, accept edits, plan, and auto. Keep pressing until you land on the mode you want.

To see where you are, look at the status bar along the bottom. It always displays the active mode, which tells you what Claude is currently allowed to run without asking. Claude Code has six permission modes altogether; the other two, Don't ask and Bypass permissions, aren't among these four everyday ones.